**We agreed on a quality bar, and it turns out our production Claude API setup doesn't reach it. Every speedup should still be measured against production, since that's what users have today, correct?**

Not in this case. A measured latency search (many latency changes weighed on an eval) normally uses the current setup as its baseline, the reference included in every pass. When that setup fails the quality bar, the first job changes: find a configuration, meaning a combination of model, effort and thinking, that clears the bar. That configuration replaces your production setup as the baseline, and the rest of the search uses it from there on. This handling is settled up front, together with the decision rules.